**Q: Does `--new-deal` on the corporate-legal cold-start interview work for any module? I figured I could use it for a board matter too.**

No. In Anthropic's Corporate Counsel Plugin (`corporate-legal`, in the claude-for-legal repository), per-deal setup is for the M&A module only. You run it like this:

```
/corporate-legal:cold-start-interview --new-deal
```

The same command accepts a separate option that names a module: `--module [m&a | board | public | entities]`. The four values correspond to the plugin's practice areas of M&A deals, board and corporate secretary, public company governance, and entity management. Run with neither option, the command performs the plugin's modular cold-start, which covers module selection and a short interview per active area.